Estimating the cost of a Claude API workload can take more than base input and output prices. Batch API requests are 50% off, and the price of a prompt cache read differs by model: Claude Fable 5.1, for example, charges $0.25 per million tokens read from the cache. The full price list, with batch discounts and prompt caching rates included, is on the Claude Platform Pricing page at https://platform.claude.com/docs/en/about-claude/pricing.